The Not logged list in `axt-verify` output needs a review even after exit status `0`. It holds Access Transparency events served without `transparency_log_leaf_index`, which the verifier for the beta transparency log reports but never fails a run on. An event lacks the index only while the organization is not enrolled in Access Transparency, or when it was recorded before the log was created. Scan the summary or `--json` output for entries dated after log creation within an enrolled period, because those are not expected.